An on-call engineer at a payments startup wants a morning alert naming colleagues who have used most of their Claude Enterprise budget. He looks for a query parameter that returns only people above 80 percent.

The Spend Limits API has no server-side filter for that ratio, so the script computes it. For each member with a positive cap, divide `period_to_date_spend` by `amount` and flag results at or above the threshold. In the Python SDK:

```python
client = anthropic.Anthropic()

rows = client.beta.organization.spend_limits.effective.list(
    user_ids=["user_01AbCdEfGh", "user_01JkLmNoPq"], limit=100
)

for row in rows:
    if row.scope.type != "user" or row.amount is None:
        continue
    cap = float(row.amount)
    if cap == 0 or float(row.period_to_date_spend) / cap >= 0.8:
        print(row.scope.user_id)
```

The loop skips `null` (unlimited) and counts `"0"` as at-limit. It needs an Enterprise Admin API key with `read:spend_limits` in a Claude Enterprise organization.